**Calling GitHub from a cloud image without the CLI**

An open-source maintainer runs Claude Code in cloud sessions on a slim image that has no GitHub CLI installed. He needs to call GitHub's API there. One of his scripts also points an environment variable at a different host, and that call is now refused.

Claude Code 2.1.288 added a built-in `gh api` to cloud sessions whose image has no GitHub CLI, which covers his first need.

The refusal comes from 2.1.290. Since that release, the built-in `gh api` in cloud sessions refuses a host other than github.com when it is set in `GH_HOST` or `GH_REPO`. The way to reach another host is to pass `--hostname` or use a full URL. He should also expect extra output, because stderr now notes requests that go to other hosts.